**Worked example: checking an inferred finding in a Claude research memo**

An analyst gave Claude Opus 5.5 five documents on an example company, Meridian Therapeutics: the 10-K, 10-Q, proxy, trial protocol and patent filings. The prompt included a boundary: "Work only from the documents I've uploaded; where the filings don't support a number, say so instead of estimating."

**The finding.** The memo linked two disclosures. Page 187 of the 10-K (annual report) described an FDA request for a 52-week cardiovascular safety assessment absent from the original protocol. The 10-Q (quarterly report) raised R&D guidance by $45M without explanation. Claude concluded that an additional safety extension study was likely, adding 12–18 months and $40–50M, and moving earliest revenue to late 2028 against management's mid-2027 guidance. The link surfaced only because both filings were in context together.

**Its status.** The added study, its cost and the delay are Claude's inference from those two passages. The filings do not state them as facts.

**How much checking it needs.** Verification effort should match the cost of being wrong. A variable name in the financial model can be skimmed. This claim changes the valuation, so it must be traced to its origin.

**The check.** The analyst first asks Claude to show its work:

> Show me the exact disclosure on page 187 of the 10-K and the R&D guidance change in the 10-Q that the safety-study finding rests on. Quote both passages, then walk through the inference step by step so I can check it against the filings.

Before acting, the analyst opens the 10-K at the cited page and the 10-Q at the R&D guidance line, and confirms that both say what the memo reports.